How much room does a planning model really get? A developer whose app writes lab protocols for a chemistry teaching lab sets a 1,500-token limit on it, assuming the number covers only visible advice and is shared across the whole request.

Both assumptions are wrong for the Claude API's advisor tool (beta, server-side), in which an executor model writes the protocol and consults an advisor model. The `max_tokens` field inside the tool definition applies to each advisor call, and it counts the advisor's thinking together with its text.

```json
{
  "type": "advisor_20260301",
  "name": "advisor",
  "model": "claude-opus-5-5",
  "max_tokens": 1500
}
```

The developer can also skip writing a length warning. The server emits a remaining-tokens budget block in the advisor's prompt so that the advisor shapes its output toward the cap. To limit the number of consultations per request, she adds the separate `max_uses` field.